**A project wrapped up and one engineer should leave its Claude Enterprise group. What responses should my code handle for that call?**

Send `DELETE /v1/organizations/rbac_groups/{rbac_group_id}/members/{user_id}` to the Admin API with a key that has the `write:rbac_groups` scope. The engineer leaves the group and stays a member of their organization. Success looks like this:

```json
{
  "rbac_group_id": "rbac_group_01UvWxYzAbCdEfGhIjKlMn",
  "user_id": "user_01AbCdEfGhIjKlMnOpQrSt",
  "type": "rbac_group_member_deleted"
}
```

Handle two errors. A 404 means the user isn't in that group. A 400 comes back for `scim` groups, the ones provisioned by your identity provider, and their membership has to be changed in the identity provider.